**Reusing a Cowork in the cloud review**

An Enterprise security team partway through assessing Cowork in the cloud doesn't have to discard that work, because the review carries over. Together with Claude chat, Cowork in the cloud is one of the two known components that most teams examine when they vet the feature that joins chat and Cowork. That feature is the new unified Claude experience, enabled through the Chat and Cowork unified setting.